Reviewing the monthly usage report, an engineering director sees that one developer's AI bill has jumped far above his usual level. Her first instinct is to restrict the account.

Ramp handles this case with a conversation. In Anthropic's "Office Hours with Boris Cherny" interview, Staff Software Engineer Austin Ray said he thinks both he and CTO Rahul Sengottuvelu have reached out when someone suddenly becomes a top spender in a certain month, way above what they normally do. They ask, "hey, what are you working on? It looks like you're spending a lot. I'm curious." If the work is platformizable, meaning it could become a shared platform, even though the person wasn't planning that, they offer to work together and expand its impact, and to get the costs down later. If the spending is a mistake, Ray said, "I'll help you with that."